**Mentor's note to a new teammate: before your first user profile delete**

You asked why we slow down around one short API call. On Claude Platform, each of our end customers has a user profile, identified by an ID that starts with `uprof_`, and their inference requests carry that ID. `DELETE /v1/user_profiles/{id}` is the right call in two situations: the end customer closes their account, or they ask us to erase their data. Once it runs, nobody can reverse it.

Traffic comes first. When the end customer is leaving, we stop putting the ID on their requests and only then delete the profile. When they stay with us after an erasure request, we create a new user profile, point their requests at the new ID, and delete the old profile last. If we offer that staying customer zero data retention (ZDR), read Anthropic's rules for replacing a user profile before doing any of those steps.

Be precise when you describe the result to others. The delete removes the profile and the details we supplied for it, including `name`, `external_user_details`, and `metadata`. Our workspaces survive, and so does the data stored in them, such as files and message batch results. Anthropic also retains the trust and safety records it keeps about that user profile ID.

One more thing surprises people. The user profile endpoints answer `404` for the ID after the delete, yet an inference request with that ID may still go through for up to about 10 minutes. Past that window, the platforms that check the ID on every request reject such requests with a `400`. Don't read an early success as permission: on every platform, we stop sending a deleted ID.